**Six tools with "wise" in their names**

Six tools come with Paycor's plugin for Claude. Going by their names, two refer to files (`upload_wise_file` and `get_wise_file_status`) and two refer to workbooks (`upload_wise_workbook` and `get_wise_workbook_status`). The remaining pair is `create_wise_upload_ticket` and `ask_wise`. A user who sees these identifiers in the Claude marketplace is looking at the listing for Paycor WISE Assistant, a plugin aimed at HR administrators.